anthropics/cwc-long-running-agents, the repository of harness primitives for long-running Claude agents, draws its patterns from two posts on Anthropic's engineering site. The earlier one is "Effective Harnesses for Long-Running Agents", dated Nov 2025. The later one is "Harness Design for Long-Running Application Development", dated Mar 2026. The repo expresses these patterns as short hooks and a subagent that a developer can read and copy.